Kenji's team has years of unwritten know-how: naming conventions, the right way to run a database migration, steps nobody may skip before shipping. Developers keep pasting bits of it into their Claude Code conversations, and each person pastes something different. As platform lead, Kenji wants a consistent way to decide where each piece should live.

The Claude Academy course "The AI-native SDLC playbook" covers exactly this decision. One of its learning goals is choosing whether a piece of institutional knowledge belongs in CLAUDE.md, a skill, or a hook, the three homes the course weighs. Hooks, for example, appear in the playbook as the mechanism that holds an action such as a release until a person approves. Kenji should already be comfortable working in Claude Code day to day to run the course's plays.